A technical writer, Owen, is drafting the setup instructions for a Claude Code shortcut his engineers built. He needs to tell readers how to get it onto their machines and where they can set their own preferences.

The README template in the plugin-dev plugin's command-development skill covers both. Under Installation, it says that the slash command is part of a named plugin and shows how to install that plugin:

```
/plugin install plugin-name
```

Under Configuration, it shows an optional file at `.claude/command-name.local.md`. The settings in that file are written as YAML frontmatter, meaning key-value lines between two `---` markers:

```markdown
---
default_arg: value
enable_feature: true
---
```

The names `plugin-name`, `command-name`, `default_arg` and `enable_feature` are placeholders in the template. Owen replaces them with the real plugin, command and setting names, and keeps the word "optional" so readers know the file is not required.